**Quick curl to list a telemetry destination's workspaces?**

*Calling api.anthropic.com directly. Just need a command I can paste.*

Set `DESTINATION_ID` to the telemetry destination's ID, which has the form `tdst_...`, and `ANTHROPIC_API_KEY` to your key. Then run:

```bash
curl https://api.anthropic.com/v1/organizations/telemetry_destinations/$DESTINATION_ID/workspaces \
    -H 'anthropic-version: 2026-10-21' \
    -H "Authorization: Bearer $ANTHROPIC_API_KEY"
```

This calls List Telemetry Destination Workspaces, a beta organization endpoint of the Claude API. The key travels as a bearer token in the `Authorization` header, and `anthropic-version` is set to `2026-10-21`. Because the command has no `page` or `limit` query parameter, you get the first page with the default size of 20 entries, newest first.